**Worked example: tracing a claim from report text to appendix row**

S&P Global's earnings-preview-beta skill, in the anthropics/financial-services repository, uses a report template in which every factual claim in the body links to a row in the Appendix. The rule covers numbers and qualitative statements alike.

Suppose the narrative says that management flagged tariff headwinds. The key phrase is wrapped in a link:

```html
<a href="#ref-25" class="data-ref">management flagged tariff headwinds</a>
```

IDs are handed out in order as the report is written (`ref-1`, `ref-2`, ...). If the tariff point comes up again later, the second mention also uses `ref-25`. Chart axis labels and tooltips need no links.

The ID has to match a row in the Appendix, which closes the report and must open with this disclaimer:

```html
<div class="ai-disclaimer">Analysis is AI-generated — please confirm all outputs</div>
```

Its table has one row per unique claim and four columns: Ref # | Fact | Value | Source & Derivation. Six groups organize the rows: Quarterly Financials, Valuation, Transcript Claims, Estimates & Consensus, News & Analyst Commentary, and Stock Performance.

If the tariff statement came from an earnings call, its row needs the verbatim excerpt in italics, the transcript name and the `key_dev_id`. A direct management quote in the body goes in a `<blockquote>` inside the executive thesis narrative and never gets a heading of its own. Had the point come from a Kensho search, the row would give the key finding, a clickable URL to the original and the query used.

A revenue number is documented differently. "S&P Capital IQ" alone is never enough, so the row adds the MCP function call:

```
get_financial_line_item_from_identifiers(identifier='WMT', line_item='revenue', period_type='quarterly', period='Q3 FY2026')
```

A margin derived from that revenue shows its full formula, with each number linked to its own row.